**Checking the amount and expiry date of Claude API credits**

A Max, Ultra, or Team subscriber who wants to know the amount of a credit and when it expires should look in the Console organization linked to their Claude plan. Within that organization in the Claude Console, Settings > Billing lists every credit along with both figures. The Claude plan itself is never billed for the usage. The credits that come with these three plans are called monthly API credits.